**How an MCP client describes itself when calling a tool**

Take a client named `example-client`, version `1.0.0`, that speaks Model Context Protocol (MCP) version 2026-07-28 and declares the `elicitation` capability. When it executes a tool with `tools/call`, its name and version go under `io.modelcontextprotocol/clientInfo`. The capability goes under `io.modelcontextprotocol/clientCapabilities`, and the version date under `io.modelcontextprotocol/protocolVersion`. All three entries belong in `_meta`, inside the request's `params`:

```json
"io.modelcontextprotocol/clientInfo": { "name": "example-client", "version": "1.0.0" },
"io.modelcontextprotocol/clientCapabilities": { "elicitation": {} },
"io.modelcontextprotocol/protocolVersion": "2026-07-28"
```